Vibe Prospecting, a plugin in the Claude marketplace, lets users search for any company or professional. A search gives access to contact details, namely emails and phone numbers, along with roles. It also covers growth signals, tech stack details, business events and website changes. The plugin's listing closes this list with "and more", so the seven named kinds of data are not presented as the full set.